A logistics company's sync worker reads cloud-run session data from Anthropic's Compliance API. It receives a 429, sleeps one second as instructed, retries, and gets another 429. Confusingly, the response headers show plenty of requests remaining.

This pattern fits the second request budget that the remote session endpoints carry on top of the shared limit of 600 requests per minute for each parent organization. A 429 from that budget always has `retry-after: 1`. The value is a minimum wait, not the actual reset time. Any `anthropic-ratelimit-*` headers on that response describe the shared limit, so they reveal neither how much of the second budget is left nor when it resets.

The worker should wait at least one second and back off exponentially if the 429 repeats, instead of retrying at a fixed one-second interval. It should also keep its pagination cursor unchanged, because the failed request returned no data.